A marketing operations specialist, Jonas, has built a Plugin and wants to upload it to the collection his engineering colleagues use. He asks his administrator whether that collection will take it.

The answer is in the `source` field of the plugin marketplace, the place those Plugins live. The administrator can read it with List Plugin Marketplaces, `GET /v1/organizations/plugin_marketplaces`, in the Claude API. A value of `manual` means the marketplace's Plugins are uploaded. A value of `github`, `gitlab` or `public_git` means they are synchronized from the Git repository the owner connected, and nothing can be uploaded into such a marketplace.

If engineering's marketplace shows `gitlab`, Jonas cannot upload there, because its Plugins come from the repository. An upload belongs in a `manual` marketplace. This endpoint is part of the Plugins API, which only Claude Enterprise organizations without HIPAA readiness enabled can use.